The MCP Infrastructure Working Group tracks its tasks for the Model Context Protocol project in GitHub issues, kept in the relevant repositories. Contributors can take on tasks based on their availability. The group's charter also plans a shared GitHub Project board, which will track priorities, owners, status and target dates and will be linked from the charter once created.